**`static_bearer` and `mcp_oauth` as the sole route to MCP authentication**

`static_bearer` and `mcp_oauth` vault credentials are the only mechanism Claude Managed Agents offers for authenticating to an MCP (Model Context Protocol) server. Each one records an `mcp_server_url`. Once the agent opens a connection to the server at that URL, the stored token is injected automatically. For the server declared below, the credential's `mcp_server_url` would be `https://mcp.linear.app/mcp`:

```json
{
  "mcp_servers": [
    { "type": "url", "name": "linear", "url": "https://mcp.linear.app/mcp" }
  ],
  "tools": [
    { "type": "mcp_toolset", "mcp_server_name": "linear" }
  ]
}
```